`band_pct` is the confidence band of the forecast in the worked example of the cash-flow-snapshot skill, from Anthropic's Small Business plugin. It is calculated as the weighted average standard deviation of customers' payment lag divided by the weighted average mean lag, so it reflects historical payment variance across customers. The sample data has a weighted average standard deviation of 3.6 days and a weighted average mean lag of 12.7 days:

```
band_pct = 3.6 / 12.7 = 28.3%
```

The forecast presents this as ±28%.